Every Monday, an engineering director at a game studio reviews a wall of charts about his teams. The programmers now work with Claude Code, and he wants a chart of his own design showing day-by-day figures for that work.

The data can come from Get Claude Code Usage Report, one of the endpoints in the Claude API's beta organization Usage Report. It retrieves usage metrics for Claude Code users, aggregated by day. The API reference states its purpose as enabling organizations to analyze developer productivity and build custom dashboards, which is the director's goal.

His tooling engineer sends a GET request to this path:

```
GET /v1/organizations/usage_report/claude_code
```

The daily metrics that come back can then feed the studio's own dashboard.